One of an independent planner's clients gets nervous whenever markets fall and understands a picture far better than a paragraph of numbers. Ahead of their next call, the planner wants a clear visual to walk through together. The Capital Group plugin for Claude lets users view and download Capital Group's client-ready charts. Its Claude Marketplace listing presents these charts as a way to power an advisor's storytelling and help clients make better investment decisions.

In practice, the planner can view the available charts inside Claude, pick one that fits the story he wants to tell about the market, and download it for the call. The charts are Capital Group's own, described as ready for clients, and the plugin requires a Capital Group Capital Ideas Pro account.